**Q: I prefer compiling my tools. Is there a from-source install for Anthropic's `ant` CLI, and will any Go version do?**

There is one, and it has a minimum version: Go 1.26.11 or later. With a suitable toolchain, run:

```bash
go install github.com/anthropics/anthropic-cli/v2/cmd/ant@latest
```

Note the `/v2/` segment in the path. Go writes the resulting binary to `$(go env GOPATH)/bin`, so that directory has to be on your `PATH` for the `ant` command to resolve. If it isn't there yet, add it:

```bash
export PATH="$PATH:$(go env GOPATH)/bin"
```

You can skip that last step when the directory is already on your `PATH`. After that, `ant` is ready for working with the Claude API.